**The `mcpServers` key**

`mcpServers` is the key in Claude for Desktop's configuration file, `claude_desktop_config.json`, under which Model Context Protocol (MCP) servers are added. Each entry names a server and says how to launch it. Claude for Desktop shows its MCP interface elements only when at least one server is properly configured. This example holds a single server called "weather":

```json
{
  "mcpServers": {
    "weather": {
      "command": "uv",
      "args": ["--directory", "/ABSOLUTE/PATH/TO/PARENT/FOLDER/weather", "run", "weather.py"]
    }
  }
}
```